`msg_type: 1` marks the handshake request in the manual WebSocket quick start of the zoom-rtms skill, part of the partner-built Zoom plugin in anthropics/knowledge-work-plugins. The backend opens a signaling WebSocket to the `server_urls` from the Zoom Realtime Media Streams (RTMS) webhook payload and sends this message, whose `meeting_uuid` field holds either the meeting UUID or the Video SDK session ID. Handling responses and connecting to the media WebSocket come afterwards.

```javascript
const signalingWs = new WebSocket(server_urls);

signalingWs.on('open', () => {
  signalingWs.send(JSON.stringify({
    msg_type: 1,  // Handshake request
    protocol_version: 1,
    meeting_uuid: idValue,
    rtms_stream_id,
    signature,
    media_type: 9  // AUDIO(1) | TRANSCRIPT(8)
  }));
});
```